**Proxies, executives and compensation in a Claude plugin**

Governance and management topics show up in five tool names on an equity research listing in the Claude marketplace. On the management side, the names are `executive-bios` and `management-compensation-drivers`. On the governance side, they are `red-flag-governance` and two proxy tools, `proxy-review` and `proxy-voting`. The plugin that lists them is Pinegap, which says it supports the fundamental research workflows of buy-side equity analysts and portfolio managers.